Claude Opus 5.6 holds a special position for conversations that leave Claude Fable 5.2 or Claude Mythos 5.2 on the Claude API. Thinking blocks carry a model's reasoning inside a conversation, and apart from those two models themselves, only Claude Opus 5.6 keeps the reasoning they produced. Every other model, Claude Fable 5.1 among them, runs its turns after the API has dropped those blocks. The rule is directional: a switch from Claude Opus 5.6 into Claude Fable 5.2 or Claude Mythos 5.2 drops the reasoning from Claude Opus 5.6.